The reg-gap-analysis skill in the privacy-legal plugin of Anthropic's claude-for-legal repository holds that not every gap is equal and sorts gaps by three criteria. First is a hard deadline with teeth, meaning an effective date plus active enforcement plus real penalties. Second is the effort-to-impact ratio: a policy language update is cheap, and a product rebuild is not. Third is what the company has already half-done; if it is 80% there for GDPR, the state law delta may be small.